The bucket is ready on Monday, but the key won't be until Thursday. That is the position of a wholesale bakery group using a recipe costing product built on Claude, and the product's developer wonders whether she must wait and submit everything at once.

She has a choice. The bakery group has a linked workspace, which is tied to its user profile and is not on Legacy zero data retention (Legacy ZDR). When turning on Enterprise Frontier Safeguards (EFS) there with the Admin API, the customer's key can be attached in the same request that attaches the bucket, or in a later request.

Splitting the work carries a condition: no request may go through the workspace until the key is attached, and that includes test requests. If she attaches the bucket on Monday, the workspace stays silent until the key follows on Thursday.